Lina maintains a nightly job that keeps a local copy of her agency's claude.ai chat list current. A colleague renamed a chat yesterday, yet Lina's copy still shows the old title, and she suspects a bug in her code.

Her job polls `GET /v1/compliance/apps/chats`, the List chats endpoint among the Claude API's compliance endpoints, org-wide (without `user_ids[]`) with `order_by=updated_at`. Incremental polling of this kind, which picks up what changed since the last run, returns a chat again in three cases: the chat receives a new message, it is moved into or out of a project, or it is deleted in claude.ai. After other edits, such as a rename, the chat is not guaranteed to be returned again.

The stale title is therefore consistent with how the endpoint works. Lina can depend on the poll for messages, project moves and deletions, but not for renames.